The Claude Managed Agents session event stream (beta) provides real-time updates while the agent works. It delivers only the events emitted after the stream opens; anything emitted earlier does not appear on it. For that reason the order of operations matters: open the stream first, then send your events, which avoids a race condition between the session's output and your connection.